A graduate student in a plant genetics lab has been handed a fresh laptop and told to get the lab's sequencing pipelines running on it. She wants one checklist of what has to be set up and in what order.

The nextflow-development skill in Anthropic's bio-research plugin, kept in the GitHub repository anthropics/knowledge-work-plugins, includes an installation reference that serves as that checklist. It has six parts: a quick install of Nextflow, Docker setup, Singularity setup for HPC (high-performance computing) systems, the optional nf-core tools, verifying the installation, and common issues. The file is `bio-research/skills/nextflow-development/references/installation.md`.

On her laptop she would follow the quick install and the Docker part, then run the verification step. If something fails, the common issues part covers a wrong Java version, a Docker permission error, and Nextflow not being found.